A thinking configuration with a token budget, `thinking: {type: "enabled", budget_tokens: N}`, is one of the breaking parameter changes met when Claude API code moves to a newer model, and its replacement is `thinking: {type: "adaptive"}`. When the target is Claude Opus 4.7 or Claude Opus 4.8, `top_k`, `top_p` and `temperature` come out of the request as well. Prefilled assistant messages give way to structured outputs where that applies. A developer can hand these rewrites to the `claude-api` Agent Skill by running `/claude-api migrate`.